**Briefing: Distress, Risk and Loans in Yardi Matrix for Claude**

*Who it is for.* Yardi Matrix, a real estate data plugin in the Claude marketplace, names analysts, investors and asset managers as the people it is designed for. Its listing describes them as needing reliable real estate data quickly so that they can make informed decisions.

*What is claimed.* Among its capabilities, the listing says that Yardi Matrix can surface distressed assets and acquisition opportunities. It also claims that the plugin can benchmark portfolios against their markets and generate data-rich market intelligence reports.

*Risk and loan tools.* Three tools with lowercase names address this area: `find_distressed_assets`, `calculate_risk_scores` and `loan_maturity_analysis`.

*The "Role_1" tools.* A separate set of five tools shares a prefix. They are `Role_1_Distressed_Asset`, `Role_1_GSE_Loan_Watch`, `Role_1_Late_Cycle_Construction`, `Role_1_Low_DSCR_Identifier` and `Role_1_Maturing_Loans_Next_2yr`.

*Where the names overlap.* Distress appears in both sets, once in `find_distressed_assets` and once in `Role_1_Distressed_Asset`. Loan maturity also appears twice, in `loan_maturity_analysis` and in `Role_1_Maturing_Loans_Next_2yr`. A third loan-related name, `Role_1_GSE_Loan_Watch`, belongs only to the prefixed set, and risk scoring is named only in `calculate_risk_scores`. The marketplace listing gives these tools by name without individual descriptions, so it does not spell out how similarly named tools differ from each other.